Three habits learned on Amazon Bedrock become mistakes on Anthropic's own AWS-billed service. Leaving the region unset works with `AnthropicBedrock`, which falls back to `us-east-1`, but here the client throws at construction. Prefixing a model ID with `anthropic.` is wrong here, where the correct form is simply `claude-opus-5-6`. Ruling out a feature because Bedrock lacks it is also wrong, since Bedrock's availability restrictions do not apply. The service where all three habits need unlearning is Claude Platform on AWS.